**Why some browser actions reach the API marked disabled**

A browser action can show up as disabled in the API request even though you never turned it off. In the beta browser toolset for Python and TypeScript, the SDK disables whatever your driver class doesn't implement. A stray call to one of those actions produces an error result, not a stopped run. Adding an `execute` override alters this list, so Claude is then offered every member that's on by default. The rule applies to any subclass of `BetaAbstractBrowserToolset20260801`.